Beatriz maintains the firewall rules for a medical imaging practice. Her habit is to deny any host whose name suggests file downloads and to distribute installers herself. While preparing computers for local Cowork sessions, she struck one such host from the Claude Desktop list.

That host needs to go back on. Claude Desktop uses `downloads.claude.ai` for three things: the virtual machine image that Cowork runs shell commands in, the Claude Code binary, and app updates. Handing out the installer addresses only the app, while the virtual machine image and the Claude Code binary also come from this host.

The Cowork (local mode) setup under the HIPAA configuration on Claude Enterprise depends on `downloads.claude.ai`, along with `claude.ai` and `api.anthropic.com`. Beatriz should allow it through the proxy and firewall, where Claude Desktop reaches it over HTTPS on port 443.